Two money decisions accompany the plan of a measured search, the staged eval comparison of latency changes for a Claude API workload. The budget for measuring is set in dollars and time, and covers either the whole plan or a smaller one with its omissions stated. The cost limit per task is needed because the plan puts paid levers, changes that cost extra, on the table. One does not stand in for the other: a budget for measuring is not a cost limit per task.